**Q: I had two terminals running Claude Code and one says "Could not refresh your login because another Claude Code process is refreshing it." What does that mean?**

Your login refresh collided with a refresh from another Claude Code process. Claude Code has two wordings for this situation:

```
Could not refresh your login because another Claude Code process is refreshing it
Failed to refresh OAuth token: another Claude Code process is refreshing it or exited mid-refresh
```

The second wording covers one more possibility: the other process may have exited partway through its refresh. Both messages are authentication errors in Claude Code, so authentication troubleshooting is the place to look for a fix. They apply across the CLI, the Desktop app, and cloud sessions, because all three wrap the same Claude Code CLI.